# `--print-handoff`

`--print-handoff` makes the MCP Inspector CLI print a JSON block for `--server-url` and exit. The block holds `deepLink`, `portForwardCmd`, `oauthStatePath` and `apiToken`, which is everything a remote script needs to drive the browser side of an OAuth login. The `deepLink` takes a browser straight to a connected Inspector. Export the same `MCP_INSPECTOR_API_TOKEN` value that the running web Inspector uses. Without it, the `deepLink` carries no `autoConnect` token and the web client rejects it.

```bash
mcp-inspector --cli --server-url https://api.example/mcp --print-handoff
```